An engineering manager notices that a skill one developer built for himself had a readable name in Monday's report and only an id in Tuesday's.

This follows from how the Claude API's Get Skill Usage endpoint (`GET /v1/organizations/analytics/skills`, Claude Enterprise plan, `read:analytics` API key) treats members' own skills, whether private or personal-plugin. Their names are not disclosed to analytics-key holders, so `skill_display_name`, the human-readable name field, is null for them.

One exception exists. When the skill's owner used it from Claude Code or Cowork in the requested period, the field shows the name that client reported at the time. The developer ran his skill in Claude Code on Monday, so the name appeared. On Tuesday he used it from neither Claude Code nor Cowork, so the field was null and the report showed the opaque `skill_name`.